# How to add a batch tool to a Claude application in Python

These steps follow the Claude Academy course "Claude with Google Cloud's Vertex AI". A batch tool is a tool you define whose input is a list of calls to your other tools. You describe it with a schema, Claude calls it with a list of invocations instead of calling the tools one by one, your code runs each invocation, and you send the combined results back.

**Step 1. Define the schema.** Each item in the `invocations` array has a `name` string and an `arguments` object.

```python
batch_tool_schema = {
    "name": "batch_tool",
    "description": "Invoke multiple other tool calls simultaneously",
    "input_schema": {
        "type": "object",
        "properties": {
            "invocations": {
                "type": "array",
                "description": "The tool calls to invoke",
                "items": {
                    "type": "object",
                    "properties": {
                        "name": {"type": "string", "description": "The name of the tool to invoke"},
                        "arguments": {"type": "object", "description": "The arguments to pass to the tool"}
                    }
                }
            }
        }
    }
}
```

**Step 2. Execute the invocations.** Claude supplies the list, and running it is your job. Each result is recorded with its `tool_name` and `output`.

```python
def run_batch(invocations=[]):
    batch_output = []
    for invocation in invocations:
        name = invocation["name"]
        args = invocation["arguments"]
        tool_output = run_tool(name, args)
        batch_output.append({"tool_name": name, "output": tool_output})
    return batch_output
```

**Step 3. Update the router.** The function that maps tool names to your Python functions needs a branch for `batch_tool`. The other three branches call tools that the example application already has.

```python
def run_tool(tool_name, tool_input):
    if tool_name == "get_current_datetime":
        return get_current_datetime(**tool_input)
    elif tool_name == "add_duration_to_datetime":
        return add_duration_to_datetime(**tool_input)
    elif tool_name == "set_reminder":
        return set_reminder(**tool_input)
    elif tool_name == "batch_tool":
        return run_batch(**tool_input)
```

**Step 4. Return the results.** Send the list from `run_batch` back to Claude in a single follow-up.